# Help desk script: prompts and refusals in Claude Desktop v6.28899.2

Support staff may hear these reports from users who updated to v6.28899.2 (2026-11-19). Each was intended behavior tied to a managed configuration key.

*"Code refused my cleanup command and never asked me."*
Confirm that `blockReadsOutsideWorkingDirectories` is on and that the session uses Auto or Bypass permissions mode. Under those conditions the release refused, without any prompt, a command that moves into a folder and then wipes its contents. `cd build && rm -rf *` is an example. The same change made more shell commands stop to ask first.

*"Claude wrote a plan in a folder that isn't on our list."*
`allowedWorkspaceFolders` gained an exception for Claude Code's `plans` folder, which is outside the listed folders. In local Code sessions Claude was allowed to read plans from it, and in Plan mode to write plans to it.

*"I saved our internal site for the built-in browser, and Claude keeps asking."*
Look at `mcpPersistentAlwaysAllowEnabled`. When it was `false`, Claude began asking again before reading or acting on a saved private-network site. Opening that site still happened without a question, so a user may see the page load and then get a prompt.

*"The 'Allow for all tasks' choice is off for a plugin tool."*
The same key explains it. A value of `false` also turned off that choice on tools belonging to a plugin's remote MCP server that Claude Code runs.